Manual and Accept edits modes in a Claude Desktop Code session do not treat the sandbox as blanket permission. The sandbox is the set of network and filesystem limits that Claude Desktop places on shell commands, and many commands that run inside it still stop and ask the user before they execute. The reason is that these commands go through Claude Code's regular permission flow. Claude Code's `sandbox.autoAllowBashIfSandboxed` setting, which is off by default, lets most sandboxed commands run without asking when it is `true`.